The fallback model's starting point after a mid-stream refusal is limited to the first model's `text` blocks. Under server-side fallback, the Claude API beta that passes a refused request to another model, it continues from that text alone. Blocks of any other type that the first model emitted remain in `content`, but the fallback model doesn't read them. When the request enables Resumable Messages, a different set of rules governs which blocks stay in `content`.